Claude Sonnet 5 (`claude-sonnet-5`) is a legacy model on Claude Platform, and the current Sonnet model is Claude Sonnet 5.6. Legacy does not mean withdrawn, because Claude Sonnet 5 is still available. Anthropic nevertheless recommends that developers consider migrating to Claude Sonnet 5.6. A migration guide for Claude Sonnet 5.6 covers what changes when an application moves over from Claude Sonnet 5.